**Our log pipeline ingests JSON, and I only care about warnings and worse. How should I configure self-hosted Claude Managed Agents?**

Override two defaults. `logging.format` is `text` unless you choose `json`, and `logging.level`, the lowest level that gets logged, is `info` unless you choose `debug`, `warn`, or `error`:

```yaml
logging:
  format: json
  level: warn
```

A third setting, `logging.errors`, determines whether the log includes the error messages of `4xx` and `5xx` responses. It is `false` by default, so those messages are left out. Before you set it to `true`, be aware that such a message can quote a value that the client sent. The variables are `CMA_LOGGING__FORMAT`, `CMA_LOGGING__LEVEL`, and `CMA_LOGGING__ERRORS`.